**An open workbook or deck that Claude can't see**

When a file is open in a Microsoft 365 app but Claude doesn't see it during a cross-app task, two checks apply. First, confirm that the Claude add-in has been activated in the app holding the file. Second, open that add-in's Settings and verify that working across apps is on. In the Claude for M365 add-ins, this option is labeled "Let Claude work across files". Cross-app work also depends on a paid plan and isn't supported over Bedrock, Vertex AI, Microsoft Foundry, or an LLM gateway.